**Q: Back-of-envelope help: I plan four example calls on one tool, two simple and two with nested objects. How many tokens?**

About 600. Entries in `input_examples`, the field of a Claude API tool definition that shows Claude how to call the tool, add to the request's prompt tokens. An example with a few flat values, such as `{"location": "San Francisco, CA", "unit": "fahrenheit"}`, adds about 100 tokens. An example with nested objects adds about 200.

Your two flat examples come to roughly 200 tokens and the two nested ones to roughly 400. Both per-example figures are approximate, so treat the total as an estimate. If you need to trim, removing one nested example saves about as much as removing two flat ones.